A company can have its employees' Claude requests run through Amazon Bedrock inside its own AWS account while those employees work in the Claude desktop app. In that setup, the app includes Chat, Claude Cowork and Claude Code. Anthropic, listing the ways to work with Claude and AWS, calls this arrangement Claude Desktop on Amazon Bedrock.